**Server-side fallbacks on refusal in the C# AWS package**

Having the server, rather than the client, handle a fallback after a refusal became supported in the Anthropic C# SDK's AWS package on 2026-06-09. This capability, called server-side fallbacks on refusal, shipped together with support for two models. The release was Anthropic.Aws 0.5.0, and the models it added were these:

```text
claude-fable-5
claude-mythos-5
```